**`claude-md-and-agents-md`**

`claude-md-and-agents-md` is a value of the `instructionFiles` option in Claude Code's agents-md plugin. In this mode the plugin loads every `AGENTS.md` beside `CLAUDE.md`, both up and down the directory tree. Duplicates are skipped: when `CLAUDE.md` already pulls a file in through an `@` import, or is itself a link to that file, the file is not loaded a second time. The comparison goes by path first and then by content.